**Claude apps gateway on AWS: the worked example**

Claude apps gateway is a private HTTPS endpoint that Claude Code sessions pass through to reach Claude models. Its AWS worked example provisions the gateway with Amazon Bedrock as the model upstream, the service that receives forwarded model requests. For compute, you choose between Amazon ECS on AWS Fargate and Amazon EKS. The configuration is a working example for customer-managed infrastructure rather than a supported production deployment. It shows how the pieces fit together, and you are expected to adapt it to your own environment.